An aquarium shop's help desk runs on Claude Sonnet 5.6. Its Java developer wants light reasoning for feeding questions and deep reasoning for water-chemistry problems. Capping reasoning tokens returned a 400, and so did switching reasoning off.

Both errors are expected on the Claude API. Thinking is always on for Claude Opus 5.6, Claude Sonnet 5.6 and Claude Opus 5.5, and these models reject a thinking budget as well as `ThinkingConfigDisabled`. Effort is the control for thinking depth, and the Java SDK sets it through `OutputConfig`:

```java
OutputConfig.Effort level = chemistryQuestion
    ? OutputConfig.Effort.HIGH
    : OutputConfig.Effort.LOW;

// on the MessageCreateParams builder
.outputConfig(OutputConfig.builder().effort(level).build())
```

The request can leave out `.thinking(...)` entirely. Passing `ThinkingConfigAdaptive` is allowed on these three models, but it is equivalent to omitting the call. With no effort set, they run at `medium`.